**payroll-prep: questioning a changed pay rate**

The payroll-prep skill in Anthropic's Small Business plugin tells Claude not to accept a changed pay rate silently. Claude shows the new and previous rates, states the dollar difference, and asks whether the change is a raise or a bad entry:

```
Luis reads USD 32.00 this period, USD 29.50 last. That is USD 100 a week.
Raise, or a bad entry?
```

According to the skill, raises and data errors are both common, and pay corrections are "miserable to unwind."